All of Jonas's tests pass, and he is drafting an email asking how to announce that companies can connect their staff to his survey connector automatically. The declaration for Enterprise Managed Auth (auto-connect, on Claude Team and Enterprise plans) is made in the developer portal at https://claude.ai/directory/manage, and Anthropic marks only Verified listings.

1. He opens his listing and clicks **Declare support** on the **Auto-connect** card.
2. He selects **My server accepts ID-JAG tokens (jwt-bearer grant)**, which checks his server's metadata. ID-JAG is the Identity Assertion JWT Authorization Grant.
3. Under **Identity sources your server accepts**, he selects **IdP-managed**, **Claude-issued**, or both.
4. If he chose **Claude-issued** and uses tenant IDs (`aud_tenant`), he sets the tenant ID field to **Required** or **Optional**.
5. He enters his setup documentation's URL in **Setup guide for admins** and saves.

Anthropic may review the declaration before marking the listing.